"This is going to change how I work," rather than "this seems useful," was the reaction Jackie Vullinghs reported from colleagues after one hour of training. The course, adapted to each function in the firm, progressed from basics to connecting the tools people already used and finally to building Skills for automating routine tasks. It was created by the Data Lead at Airtree, the venture capital firm where Vullinghs is a Partner, to get staff started on Claude Cowork.